`permission_policy` sits beside `input_schema` in a Claude Managed Agents custom tool definition. The full entry in the agent's `tools` array has `"type": "custom"`, a `name`, a `description`, the schema and the policy object:

```json
{
  "tools": [
    {
      "type": "custom",
      "name": "get_weather",
      "description": "Fetch current weather for a city.",
      "input_schema": {
        "type": "object",
        "properties": {
          "city": { "type": "string", "description": "City name" }
        },
        "required": ["city"]
      },
      "permission_policy": { "type": "auto" }
    }
  ]
}
```

The policy can be `always_allow` (the default), `always_ask` or `auto`. Your application runs the tool. An update that resends the tool without `permission_policy` silently resets it to the default.